**What exactly is inside `office_metrics.word`? I'm defining table columns.**

You need six columns, and the same six apply to `excel`, `outlook` and `powerpoint`. In the List User Activity response (`GET /v1/organizations/analytics/users`, Claude Enterprise, `read:analytics` scope), each Office product object under `office_metrics` reports Office Agent activity with:

- `connectors_used_count`: MCP connector invocations
- `distinct_connectors_used_count`: distinct MCP connectors used
- `distinct_session_count`: distinct Office Agent sessions
- `distinct_skills_used_count`
- `message_count`
- `skills_used_count`: skill invocations

Make the three `distinct_` columns nullable. The distinct connector and session counts are approximate in date-range mode (typical error under 2%) and null on aggregated rows where they cannot be computed.